**Telling activation failures apart**

When a request to activate an organization's bucket fails, the HTTP status alone may not identify the cause, because six of the method's specific error codes share status 400. The distinguishing code is found in the response body, inside `error`, then `details`, under `error_code`. This path, `error.details.error_code`, is where the beta Activate External Storage method of the Claude API places its method-specific codes. Error handling also has to allow for the API's general HTTP errors, which any method can return.